**Does platform approval cover every customer's EFS setup?**

No: being enrolled as an Enterprise Frontier Safeguards (EFS) platform on Amazon Bedrock still leaves work to do for each company that the platform serves Claude to. If three end customers use EFS, the platform goes through the steps three times. For each one it first settles the bucket and key, then begins by checking eligibility, creating a user profile that carries an attestation, creating a Bedrock project, and linking that project to the profile. This repeated procedure is end customer onboarding.